`beta_managed_agents_session_refusal_stop_details` and its companion `beta_managed_agents_session_refusal` are the refusal schemas for Claude Managed Agents. Both are listed on `beta/sessions/events` in the Claude API reference. They are relevant to code that handles the `session.status_idle` event, which reports a refused turn. The Messages API has its own refusal definitions, such as `refusal_stop_details` on `messages`, so look under the session events entry when working with agent sessions.